After years on MySQL, a database administrator has been handed a SingleStore system. He keeps meeting unfamiliar design choices about how tables are stored and keyed, and he wonders where his MySQL habits will stop working.

The `singlestore-knowledge` skill, one of three skills in the SingleStore plugin for Claude Code, covers SingleStore fundamentals and performance. Its topics include architecture (aggregators, leaves and Helios clusters), shard keys and sort keys, rowstore versus columnstore, reference tables, indexes, projections and MySQL compatibility gaps.

Two parts of that list line up with his concerns. The rowstore versus columnstore topic and the shard and sort key topics address table design, and the MySQL compatibility gaps address what doesn't carry over from his earlier work. SingleStore itself makes the plugin that contains `singlestore-knowledge`.